A graduate student needs to approve access to her Zoom account a single time and has written no server to receive the reply. For development without a redirect endpoint, the OAuth guide in the partner-built Zoom plugin (Anthropic's knowledge-work-plugins repository) offers a plain `localhost` redirect:

```text
http://localhost:3000/oauth/zoom/callback
```

If no local app handles that callback yet, the browser may show a failed page load after she approves. The `code` and `state` values still appear in the browser URL, so she can copy them and paste them into Claude or her terminal flow to continue the token exchange manually. This approach needs no tunnel and no third-party capture service, and the authorization code stays on her machine. The costs are a manual copy and paste every time and no automatic code exchange or refresh flow, which makes it less convenient if she repeats the authorization often.